# Code review: moving a Claude Code model map into managed settings

**Change under review.** A platform engineer's organization sets `availableModels` (the allowlist of selectable models, containing `"opus"` and `"sonnet"`) and `enforceAvailableModels` in Claude Code managed settings. The engineer added this block to one repository's project settings:

```json
{
  "modelOverrides": {
    "claude-opus-4-7": "arn:aws:bedrock:us-east-2:123456789012:application-inference-profile/opus-prod",
    "claude-opus-4-6": "arn:aws:bedrock:us-east-2:123456789012:application-inference-profile/opus-46-prod",
    "claude-sonnet-4-6": "arn:aws:bedrock:us-east-2:123456789012:application-inference-profile/sonnet-prod"
  }
}
```

**Comment 1: the shape is right.** `modelOverrides` is an object in a settings file, with an Anthropic model ID on the left and the provider's ID, here an Amazon Bedrock inference profile ARN, on the right.

**Comment 2: the allowlist can stay as it is.** You asked whether `"opus"` stops matching once Opus versions point at ARNs. It keeps matching, because Claude Code evaluates `availableModels` against the Anthropic model ID and not against the override value.

**Comment 3 (blocking): the enforced Default won't see this block.** With `enforceAvailableModels` set in managed settings, the enforced Default model resolves through managed `modelOverrides` alone. An admin's mapping of a version to an inference profile ARN is honored there. Project and user overrides change nothing about it.

**Comment 4 (blocking): direct IDs won't see it either.** On Claude Code v2.1.200 or later, a managed `availableModels` list means that only managed overrides apply to an Anthropic model ID passed through `--model`, `ANTHROPIC_MODEL`, or an `ANTHROPIC_DEFAULT_*_MODEL` variable. Someone running `--model claude-opus-4-7` would not get `opus-prod` from this file. A project entry also cannot bring back a model that the managed list excludes, since no settings source's overrides resolve such an ID.

**Requested change.** Move the block, unchanged, into managed settings.